**"Which addresses do you send from?"**

Customers keep asking Mei, who operates an alerting server, for the addresses her notifications come from.

Under the Model Context Protocol (MCP) Events extension (SEP-3415, created 2026-10-05, status Final), a server MAY publish its webhook egress ranges on its Server Card as an array of CIDR strings. They go in the `egressIpRanges` member of `remotes[].extensionsInfo["io.modelcontextprotocol/events"].webhooks`, a location that depends on ext-server-card#55. On the remote entry, with an example range:

```json
"extensionsInfo": {
  "io.modelcontextprotocol/events": {
    "webhooks": { "egressIpRanges": ["203.0.113.0/24"] }
  }
}
```

A server without a Server Card SHOULD document its ranges out of band. Source IP allowlisting is defence in depth and not the security boundary. Gateways that cannot obtain stable ranges, as with serverless or dynamic NAT, rely on the HMAC signature alone, which is sufficient.